# Worked example: checking an SSH setup before using Claude Desktop SSH sessions

A developer on macOS wants Claude Desktop to run Claude Code on three remote machines. Desktop keeps forwarding settings off on its own connection to a remote machine, but an administrator checks the setup for cases where the developer's SSH config still decides.

| Remote machine | How it is reached | Forwarding in the SSH config |
| - | - | - |
| `dev-a` | Through the jump host `bastion` | `GSSAPIDelegateCredentials` for `bastion` |
| `dev-b` | A `ProxyCommand` that runs `ssh` to `gateway` | `ForwardAgent` for `gateway` |
| `dev-c` | A shared connection (`ControlMaster` with `ControlPath`) | `LocalForward` for `dev-c` |

**`dev-a`.** Desktop honors `GSSAPIDelegateCredentials` at the machine that the connection passes through. The team doesn't want it at `bastion`, so the developer removes it for that host.

**`dev-b`.** The `ssh` that `ProxyCommand` runs signs in to `gateway` and can forward what the config sets for `gateway`. Removing `ForwardAgent` for `gateway` stops that.

**`dev-c`.** On macOS, as on Linux, a Desktop terminal or `!` command that joins the shared connection keeps what it forwards. The developer removes `LocalForward` for `dev-c` from the config on the Mac and then runs:

```bash
ssh -O exit dev-c
```

This closes the shared connection and everything that uses it.

**One more finding.** The SSH server on `dev-c` has `-R` on its `Subsystem sftp` line for read-only access. The option doesn't make the session read-only, because file access outside the SFTP service bypasses it, and Claude Code edits files directly on the machine.